Starting a Remote Control session on your computer from your phone or from claude.ai, with no folder picked, became possible on 2026-12-04 with Claude Desktop v18.35363.2. Two situations ruled it out: a third-party deployment, and a HIPAA restriction. Elsewhere, the ability depended on a Code setting that shipped turned off, named "Sessions with no folder".